**Q: Where do the braces go? I tried nesting `cache_control` under `javascript_exec` in Claude's browser toolset and I suspect that's wrong.**

It is. On the Claude Messages API, `browser_toolset_20260801` is a client toolset, a single `tools` entry covering several member tools that your application runs. The `configs` object is keyed by member name, and `cache_control`, which sets the prompt-cache breakpoint, sits beside it at the entry level:

```json
{
  "type": "browser_toolset_20260801",
  "configs": {
    "javascript_exec": { "enabled": true }
  },
  "cache_control": { "type": "ephemeral" }
}
```

This enables the `javascript_exec` member and marks the entry for caching. A member's value accepts only `enabled` and `defer_loading`, so `cache_control` never goes inside it. One caveat: if the members use `defer_loading`, leave `cache_control` off the entry too and place it on a non-deferred tool.